**A new parameter or a new sentence, the same label**

Adding a parameter to a tool's `input_schema` halfway through a Claude Fable 5.1 conversation invalidates the thinking blocks minted earlier. Rewording that tool's description, with the schema left alone, does exactly that too. The Claude API's preserved-thinking prefix check, which requires unchanged content before a replayed `thinking` block, uses a single word for both edits. Either one is reported as `prefix_binding_mismatch` with `pattern=tool_schema_changed`.